To check that alerts fire when Claude rejects a request, the on-call engineer for a flight-delay notifier wants to send one with no conversation in it. Simply skipping that field in Java fails early, because `build()` throws `IllegalStateException` for an unset required parameter.

The Anthropic Java SDK has a marker for deliberate omission. Passing `JsonMissing.of()` to the builder method forcibly leaves out a required body parameter or property:

```java
import com.anthropic.core.JsonMissing;

MessageCreateParams params = MessageCreateParams.builder()
    .maxTokens(1024L)
    .model(Model.CLAUDE_OPUS_5_6)
    .messages(JsonMissing.of())
    .build();
```

Calling `client.messages().create(params)` with this object gets an error from the API, which is the failure the engineer wants to trigger.

Only some required parameters can be dropped this way. On a Messages request, omitting `model` or `maxTokens` makes both `create()` and `createStreaming()` throw an exception. Omitting `messages` makes `createStreaming()` throw as well, so this drill has to use `create()`.